**Worked example: a billing session across two companies**

Suppose an owner runs two businesses, a design studio and a print shop, both on QuickBooks Online, and uses the Intuit QuickBooks Plugin for Claude.

1. **Check what is owed.** She starts with the studio and asks who owes it money and which bills are coming due. The plugin can show both, and it can also analyze profitability, cash flow and balance sheet health.

2. **Bill a new client.** She adds the client as a customer and adds the service as a product. She then creates an invoice. The plugin can create, update, send, duplicate and schedule both invoices and estimates, so last month's estimate for a similar job could be duplicated instead of rebuilt. Because this client pays monthly, she sets up a recurring invoice.

3. **Ask for payment.** She generates a payment link for the new client and a reminder for a late payer. According to the plugin's listing on claude.com, there is always a clear preview and the user's confirmation before anything goes out, so she reads both and confirms.

4. **Change companies.** Users who manage more than one company can switch between them in a single conversation, so she moves to the print shop without starting over.

5. **Record activity.** For the print shop she records a paper supplier's bill and a deposit. Expenses, payments, transfers and journal entries can be recorded through the plugin as well.